A solo developer named Rafael builds a tutoring agent on Claude Managed Agents (CMA). To give it something to remember about each student, he saves notes in his own database and pastes them into the prompt at the start of every session.

CMA has a Memory feature, and the Anthropic TypeScript SDK added it in version 0.91.0, released on 2026-04-23. It arrived as a public beta, a status Rafael should weigh before replacing his notes table.

A second release is worth recording as well. Version 0.110.0, released on 2026-07-02, added the beta header `agent-memory-2026-07-22` to the SDK. The date inside the header's name is later than the release date, and both are correct as written. If his code needs the `agent-memory-2026-07-22` value from the SDK, version 0.110.0 is the minimum.